`StreamEvents` is step one of five when streaming a Claude Managed Agents turn with the Anthropic Go SDK (beta). After it come `defer stream.Close()`, `Events.Send` with the user message, the `stream.Next()` loop, and finally `stream.Err()`. It leads because the stream delivers only events that occur after it opens.

```go
stream := client.Beta.Sessions.Events.StreamEvents(ctx, session.ID, anthropic.BetaSessionEventStreamParams{})
defer stream.Close()
// params: anthropic.BetaSessionEventSendParams with the user message
if _, err := client.Beta.Sessions.Events.Send(ctx, session.ID, params); err != nil {
    panic(err)
}
for stream.Next() {
    // handle stream.Current(); exit on terminated or non-requires_action idle
}
if err := stream.Err(); err != nil {
    panic(err)
}
```